About 35% is the drop in median time to first token (TTFT) that Anthropic reported on November 2, 2026 for requests with 500k to 1M tokens. TTFT is the wait before Claude starts responding. Anthropic gave the number in the context of Claude Code, where a new Messages API feature was turned on by default for most users. That feature, which spares agents from resending the full conversation each turn, is message threads.